Mei organizes a community festival and has a folder of posters and photos that should end up in the committee's shared storage app. She tells Claude to upload the whole folder, and it can't.

File transfers with connectors, the beta feature that lets Claude send files to an app connected from the connectors directory, handles files but not folders. Mei needs to attach the individual files or tell Claude which ones to send. If several files are too large together, she can ask Claude to send them one at a time. In a chat, one batch is limited to 10 files and 500 MB in total.

The photos need a second look. A photo she attaches may be sent as a smaller copy, so the version in the storage app may not match her original, which matters if the print shop will use it.